Two colleagues at a surveying firm disagree about where Claude should run their desktop drafting software. One wants a fresh container for each job, and the other wants to attach to a virtual machine that already shows the program on its screen.

Either plan suits the computer use tool, the `computer_toolset_20260801` toolset that models such as Claude Opus 5.5 use on the Claude API. The first implementation step is to provide a display that Claude interacts with, and you may create a virtual display or connect to an existing one. Setting this up typically involves Xvfb (X Virtual Framebuffer) or similar technology.

The display matters because the firm's own application runs every call, in an environment that the firm controls. When Claude calls `screenshot` or `left_click`, their code captures or clicks that display and reports back.